**An alert just landed: getting a first diagnosis**

When an alert arrives in Slack and the on-call engineer wants an initial read on its start time, nearby changes and where to look first, the place to ask is the alert's own thread. A reply there starts Claude Tag's investigation of that one alert, provided the channel has a Monitoring connection:

```text
@Claude investigate this alert: when it started, what changed around then, and what you'd look at first. Post findings here.
```

What comes back is a first pass at diagnosis, posted in the thread.